**My end customer linked their user profile. That means they're approved now, right?**

No. Linking in Anthropic's Verification Portal grants no approval. A user profile is how Claude Platform tells one end customer's traffic apart, and linking only connects that profile to the customer's own Anthropic organization. Approval belongs to the organization, which applies for programs in the portal. Whatever programs the organization has been approved for then take effect on requests that include the linked profile's ID, so keep sending that ID on each request you make for the customer. One case needs an extra step: the customer has to switch on Cyber Verification Program access levels for each linked profile.